**Q: `sandbox_path` resource on Bedrock: can `path` be relative, or use `{session_id}` like `s3_uri` does?**

No to both. In a Claude Managed Agents create-session request on Amazon Bedrock (beta, `POST /anthropic/v1/sessions`), a `sandbox_path` resource names a folder or file already in the sandbox, and its required `path` must be absolute, starting with `/`. The value can hold up to 1024 printable ASCII characters. It cannot contain a ".." segment, and it cannot contain a template variable, so the `{session_id}` placeholder that S3 resources accept in `s3_uri` is not available here.

```json
{ "type": "sandbox_path", "path": "/opt/tools/config.yaml" }
```

Values such as `tools/config.yaml`, `/opt/../etc` and `/data/{session_id}` break these rules.